The tabular-review skill's Google Sheets spec, part of Anthropic's corporate-legal plugin, lists two Sheets features for structuring the review grid. It recommends defining a named range over each column so that downstream formulas, such as pivot tables and conditional counts, are readable. It also notes that a hidden `_state` column per data column can drive the color coding through conditional formatting rules, which it calls cleaner than per-cell formatting and able to survive sorting.